What caused the edit, where in the code it happens, which class of traffic it affects, and whether anyone intended it: a Claude API preserved-thinking audit answers all four for each history rewrite that can invalidate later `thinking` blocks. The findings covered are all verdicts from diffing pairs of consecutive requests, plus those code leads that have been confirmed. Intent is noted as deliberate or accidental, and the cause, phrased in the API's words, is written down as the `pattern`.